**Claude answered my test request after I finished the Idira SWA setup. Am I done?**

A reply is half of the check. For a spiffe-helper setup that federates Idira Secure Workload Access (SWA) to the Claude API, confirm two things: Claude replies, and the Claude Console records a successful exchange of your JWT-SVID (the SWA-issued identity token) for an Anthropic access token.

Open the Workload identity page and select the **Authentication events** tab, at `platform.claude.com/keys/workload-identity?tab=history`. A successful exchange there, plus the reply, means Workload Identity Federation is working.

If Claude replied but the tab shows no exchange, the SDK used another credential. Unset `ANTHROPIC_API_KEY` and `ANTHROPIC_AUTH_TOKEN`, then run the request again.